**Q: Within the Claude 5 generation, is tool definition support limited to Opus and Sonnet, or do Haiku, Fable and Mythos have it?**

All five families are represented. On Claude Platform, defining tools is stable and supported on these 5-series models:

- Opus: `claude-opus-5-6`, `claude-opus-5-5`, `claude-opus-5`
- Sonnet: `claude-sonnet-5-6`, `claude-sonnet-5-5`, `claude-sonnet-5`
- Haiku: `claude-haiku-5-5`
- Fable: `claude-fable-5-2`, `claude-fable-5-1`, `claude-fable-5`
- Mythos: `claude-mythos-5-2`, `claude-mythos-5-1`, `claude-mythos-5`

That makes thirteen model IDs, with Haiku contributing a single one. Version suffixes differ by family: the suffixed Opus and Sonnet IDs end in `-5-5` and `-5-6`, while the Fable and Mythos ones end in `-5-1` and `-5-2`.